Claude's built-in safety guidelines and content policies stay in force regardless of what an organization's owners write, and any directive that clashes with Claude's core training goes unfollowed. This limit applies to organization instructions, the custom instructions available to Owners and Primary Owners on Team and Enterprise plans. They can set tone, formatting, and context, but they aren't a way to switch safety behaviors off.